**Does the "documents on top" layout only pay off on the biggest Claude models? We route across several and I'd rather not maintain two templates.**

One template is enough. With inputs of 20k+ tokens, placing long documents near the top of the prompt, ahead of the query, instructions and examples, improves performance across all models. That covers the current lineup of Claude 4.6 and later models and Claude Haiku 4.5.

As for the size of the gain, tests showed that putting the query at the end can lift response quality by up to 30 percent. Read that as a ceiling rather than a typical result. The effect is strongest on complex inputs that combine multiple documents, so those are the templates to reorder first.